Hundreds of kilobytes of expense data versus a few lines: that gap separates two ways of checking 20 employees against their budgets with Claude. The first makes 20 model round trips and loads thousands of line items into the context window. The second has a single script run the 20 lookups, filter them and report just the people over their limits. The second approach is programmatic tool calling, which uses the code execution tool at `code_execution_20260120` or later.